Lena installed Claude Code an hour ago on her first day as a junior developer. She searched for a configuration file to look at, found none, and suspects a broken install.

Nothing is broken, because installing Claude Code doesn't create any settings file. A file that is already present on a machine or in a project came from somewhere else.

Managed settings, such as `managed-settings.json`, are deployed by an organization. Lena doesn't create or edit them. The shared project file, `.claude/settings.json`, may already be committed in a project that uses Claude Code, so she can look for it in the repository she cloned. If the project has none and the team wants common settings, she creates it at `.claude/settings.json` in the project folder.